# Worked Example: From One Bibliography Line to Related Genes

A graduate student has a single reference copied from a bibliography and wants to learn more about the work. She uses Claude with the PubMed connector, which links Claude to the PubMed database of biomedical literature.

**Step 1: Connect.** As an individual user, she opens Settings > Connectors in Claude, finds "PubMed" and clicks "Connect".

**Step 2: Verify the reference.** She writes, "Look up this citation: Smith J, Nature 2020, vol 52, page 811." The connector lets Claude match a journal citation to a PubMed ID (PMID), which is how a reference is checked against the database.

**Step 3: Get other identifiers.** Her notes are organized by DOI, so she asks Claude to convert the PMID. The connector converts among three formats: PMID, PMC ID and DOI.

**Step 4: Pull the details.** "Who were the authors for that study?" and "When was that paper published?" draw on article metadata, which covers abstracts, authors, publication dates, citations and links to the full article.

**Step 5: Widen the search.** She asks for other papers by the same author, then for papers on the same keywords. Searches can also go by journal or use advanced query syntax. "Find similar studies to this one" looks for related articles across NCBI databases.

**Step 6: Follow the biology.** The connector primarily accesses PubMed and PubMed Central, but asking for connections reaches related data in other NCBI databases such as Gene, Protein and Nucleotide. She finishes with "Find genes associated with this article" and "Show me protein sequences referenced in this paper."